**Worked example: a travel app with a research chat and a trip card**

A developer builds two screens with Claude for Foundation Models, the beta Swift package for the OS 27 betas, where `auth` is a credential configured earlier.

The research chat needs current information, so its model gets server-side tools. These execute on Anthropic's infrastructure inside one round-trip, and the choices are web search, web fetch and code execution. They belong in `serverTools:` on the model, not in the framework's `tools:` array, which is for client-side tools run on the device.

```swift
let researcher = ClaudeLanguageModel(
  name: .sonnet5,
  auth: auth,
  serverTools: [.webSearch(maxUses: 5), .codeExecution]
)
let chat = LanguageModelSession(model: researcher)
let reply = try await chat.respond(to: "What should I see in Kyoto?")
let activities = chat.transcript.claudeServerToolActivities
```

`activities` covers each server-side round-trip in the conversation. Had the model called one of the app's own tools alongside a search, that search result could arrive in a later response, and this list would still pair it with its call.

Users resume chats later, so the app persists the `Transcript`. Thinking signatures, search results, citations and any search still running when a client-side tool was called are stored on entries under the reserved `claude.content` metadata key. The package replays them on later turns, after persistence too. The developer leaves that value alone as opaque data.

The trip card needs typed fields, so it uses structured output:

```swift
@Generable
struct Trip {
  @Guide(description: "Destination city") var destination: String
  @Guide(description: "Length in days") var days: Int
}

let planner = LanguageModelSession(model: ClaudeLanguageModel(name: .sonnet5, auth: auth))
let response = try await planner.respond(to: "Plan a trip to Tokyo.", generating: Trip.self)
print(response.content.destination)
```

Structured output depends on the model's capabilities, and `.sonnet5` has it, like all compiled-in constants.